A bug hunt across a whole service and a migration touching hundreds of files share a problem: in Anthropic's words, such jobs are "too big for one agent in one pass." Claude Code addresses that scale by dividing the work among many subagents running side by side under a script it writes. Anthropic calls the feature dynamic workflows and introduced it on May 28, 2026, as a research preview on Max, Team, and Enterprise plans.